**Q: I voided an invoice in Airwallex last month. Why does it still come back when I list unpaid invoices?**

A: A voided Airwallex invoice keeps `payment_status: UNPAID`. A list filtered on payment status alone therefore includes invoices that nobody owes. The invoice-chase skill in Anthropic's small-business plugin lists this as a known failure mode and says always to pass `status: FINALIZED` too, so that the filter uses both fields:

```
payment_status: UNPAID
status: FINALIZED
```

The skill allows one alternative, which is to drop any row whose `status` is `VOIDED` from the results. Either approach keeps voided invoices out of the list of customers to chase.